Amazon Bedrock (bedrock-runtime) places two limits on async tools, the Claude Messages API feature that lets an application answer a slow tool call with a running result and send the final result later. First, requests must go through InvokeModel, because Converse doesn't support the feature. Second, the feature isn't available in AWS GovCloud. Both limits apply to every model supported on this platform, including Claude Opus 5.6 and Claude Sonnet 5.6.